Helper code in a hotel-rate updater stamps a caching marker onto every tool result it sends back to Claude. The agent drives an admin website, and one turn can produce several results, so the helper burns through the request's allowance without caching anything extra.

Claude API prompt caching allows four breakpoints per request, each set with `cache_control`. With the browser use or computer use toolset, a batch action groups a turn's member `tool_use` and `tool_result` blocks. A `cache_control` marker on any of those blocks is accepted, but it takes effect at the end of the batch. Three markers in one batch therefore behave as a single breakpoint, while all three count toward the limit of four.

The helper should place at most one marker in any turn.